On Claude Sonnet 5.6, thinking cannot be turned off. The model always thinks, so the Messages API option that makes Claude answer with no reasoning first does not apply to it, and code that turns off thinking fails on a model that always thinks. Developers migrating to Claude Sonnet 5.6 from a setup that ran with thinking off should begin at `low` effort.